In Phase 1 (Mine), the `oncall-setup` skill of Anthropic's oncall-kit has Claude draft one reference file per failure class, a symptom-named cluster of past incidents. The structure follows the worked example `skills/triage/references/test-failures.md`: symptoms, first checks generalized from the queries humans actually ran, a correlation table of "if you see X and Y, it means Z", known-cause pointers into `lessons.md`, and escalation hints. Every mined row must carry provenance, in one of these forms:

```
(seen 3×: INC-nnn, INC-nnn, INC-nnn)
(seen 1×, unverified)
```